"Use Claude through Bedrock" was the whole ticket handed to a contractor working on a hotel chain's C# housekeeping scheduler. He found two similar-sounding options in the Anthropic C# SDK and assumed they were the same client under two names.

They are different clients. The Bedrock client class is `AnthropicBedrockMantleClient`, with "Mantle" in the name, and it lives in the `Anthropic.Bedrock` namespace. `AnthropicAwsClient` is another platform client, found in `Anthropic.Aws`. Each one comes as its own NuGet package, so installing one does not supply the other.

Since the ticket names Bedrock, the scheduler needs the Bedrock package and this import:

```csharp
using Anthropic.Bedrock; // AnthropicBedrockMantleClient
```

A project that wants `AnthropicAwsClient` instead installs that client's package and writes `using Anthropic.Aws;`.